**What does `@anthropic-ai/sdk` use to make HTTP calls, and can I swap it?**

*Curious whether it needs anything from the environment. I'd also like it to use a different implementation from an npm package.*

By default, the Anthropic TypeScript SDK requires a global `fetch` function to be defined. Two routes let you substitute another one. The first is a polyfill, which assigns your function to the global:

```typescript
import fetch from "my-fetch";

globalThis.fetch = fetch;
```

The second gives the function to the client when you create it:

```typescript
import fetch from "my-fetch";

const client = new Anthropic({ fetch });
```

In both snippets, `my-fetch` stands for your package. If you only need custom options and the existing function is fine, use the `fetchOptions` object instead of replacing `fetch`.